**Adjusting a design borrowed from another cloud**

A university's course-advising team runs Claude on Microsoft Foundry. A colleague elsewhere shares a design in which the timetable server is declared once on a hosted agent, and the team's developer wants to know whether to copy it.

The design uses the MCP connector, which gives Claude access to tools on remote Model Context Protocol servers, through Claude Managed Agents. On Microsoft Foundry, the connector is available in beta for all models through the Messages API. Managed Agents is not listed for the connector there; that pairing is listed for the Claude API, Claude Platform on AWS and Claude Models on Google Cloud (Anthropic managed).

The team should build on the Messages API. Each request includes the timetable server in `mcp_servers` and a matching `mcp_toolset` object in `tools`, and it carries the beta header `mcp-client-2026-11-21` or `mcp-client-2025-11-20`.